A team keeping an inventory of the agents defined in its Claude Managed Agents workspace needs lifecycle notices about the agent resources, which differ from the agent events that flow on a session's event stream. The beta webhooks `agent.created`, `agent.archived` and `agent.deleted` cover creation, archival and permanent deletion. For changes there is `agent.updated`, with one limit: it reports newly published versions and skips updates that produce no new version.